The tunnel's page in claude.ai is where the response to a leaked MCP tunnel token begins in Claude Enterprise. An Owner, meaning a person with the Owner or Primary Owner role, opens it from **Organization settings > Tunnels** (https://claude.ai/admin-settings/tunnels) and starts there immediately to cut off access. Steps that don't name the Owner are carried out by the engineer who runs the tunnel stack.